One string template builds every hostname in a bash smoke test for a bike-share support bot: it glues a location variable onto `-aiplatform.googleapis.com`. That worked for `us-east5`, and the developer now wants the same cURL script to try `eu` and `global`.

The template fits only one of the three endpoint types on Claude Models on Google Cloud (Google managed). In a cURL request, the endpoint type sets both the host and the `locations` segment of the URL. The hosts are:

| Endpoint type | Host |
| --- | --- |
| Global | `aiplatform.googleapis.com` |
| Multi-region, US | `aiplatform.us.rep.googleapis.com` |
| Multi-region, EU | `aiplatform.eu.rep.googleapis.com` |
| Regional | `{region}-aiplatform.googleapis.com` |

The script therefore needs a branch per type, and each branch should set the host and the `locations` segment together. Whichever host it uses, the URL ends in `:rawPredict`, or `:streamRawPredict` for streaming.